Code that deletes old thinking from a chat history before each Claude API call is unnecessary on an Opus model older than Claude Opus 4.5. Passing the blocks back is fine: the API removes them, so they do not become input tokens in subsequent turns and the context window keeps more room for the conversation. Their only charge is the output-token billing at generation. Such a model is described as one that strips previous thinking blocks.